Composition keywords (`oneOf`, `anyOf`, `allOf`, `not`) are allowed in the `inputSchema` of a Model Context Protocol (MCP) `Tool`, with one piece of guidance in the 2026-07-28 schema: declare `properties` at the schema root, and limit the branches to presence assertions such as `required`. The reason is that a subschema failing on a type error cannot be told apart from a subschema that does not apply. Type constraints placed inside `oneOf` branches consequently go unenforced for whichever branch does not match.